Destroying an RBAC (role-based access control) group deletes it, and so does replacing it. By default, the Anthropic Terraform provider refuses both operations on an `anthropic_beta_rbac_group` resource. Anyone who does intend to remove or replace the group must first switch the safeguard off and apply that change on its own, before the destroy or replace:

```terraform
deletion_protection = false
```

The safeguard is the resource's one optional argument, the Boolean `deletion_protection`, whose default value is `true`.